**Q: I assumed Java and Rust would use the same property path as C# for Claude's rate limit endpoints. Why doesn't `client.Organization.RateLimits` carry over?**

That spelling belongs to the C# and Go SDKs only. Anthropic's Java and Rust SDKs reach the Rate Limits API through chained method calls, and they differ from each other in casing.

C# and Go:

```
client.Organization.RateLimits
client.Organization.Workspaces.RateLimits
```

Java:

```
client.organization().rateLimits()
client.organization().workspaces().rateLimits()
```

Rust:

```
client.organization().rate_limits()
client.organization().workspaces().rate_limits()
```

The first line of each pair covers organization-level limits, and the second covers the limits of workspaces. Java writes `rateLimits()` in camel case, whereas Rust writes `rate_limits()` with an underscore. Whichever language you use, the endpoints are part of Claude Platform's Admin API and require Admin API credentials, so a key scoped to a single workspace won't work.